**Design note: refusal handling for a multi-turn chat service on the Claude API**

*Decision.* The service uses server-side fallback, a beta feature of the Messages API. When a request is refused, the API retries on another model during the same call. Users see one round trip, we write no retry loop, and each response identifies the model that replied.

*Fallback models.* We request `claude-opus-5-5` and name our own replacements:

```python
fallbacks = [{"model": "claude-opus-5"}, {"model": "claude-opus-4-8"}]
```

The `fallbacks` list takes at most three entries, run in sequence until one model answers. We can only list models that `claude-opus-5-5` permits as fallbacks. Should one attempt need its own settings, such as a different `max_tokens`, its entry can set them.

*Later turns.* A behavior called sticky routing affects conversations that have already fallen back. For roughly 1 hour, follow-up requests in the same conversation can be sent directly to the fallback model, which avoids an attempt that would probably be declined. Our logging therefore records the response's `model` field on every turn instead of assuming the requested model.

*Token accounting.* We log `usage.iterations`, which holds one record per attempt: `type`, `model`, `input_tokens`, `output_tokens`, `cache_read_input_tokens` and `cache_creation_input_tokens`. A `type` of `message` is the requested model and `fallback_message` is a fallback model. In Anthropic's sample response, top-level `usage.input_tokens` (412) and `usage.output_tokens` (264) mirror only the answering attempt, not both attempts summed.

*Alternatives set aside.* Client-side fallback would apply if we wanted the SDK to retry, or if our model or platform lacked server-side support. A hand-written retry would apply if app logic chose the model. Neither condition holds today.